**How far back does the Compliance API Activity Feed go?**

The Activity Feed keeps its data for 6 years. That number doesn't come from legacy zero data retention (Legacy ZDR) or HIPAA readiness terms. Data you can access through Anthropic's Compliance API has a retention model of its own that sits outside both arrangements.

Don't apply the 6-year figure to everything the Compliance API exposes, since the rules vary by data type. For instance, chat, file, and project content from claude.ai follows your organization's retention policy unless a user deletes it sooner, and remote session transcripts have no default retention period.